A mobile developer, Renato, thinks Claude Code had no good reason to stop and ask permission for a harmless step. He has been noting such cases in a text file with no idea where to send them.

When a permission prompt shows the `report unwanted prompt` hint, he can report it as unwanted on the spot. The keybinding action is `permissionPrompt:reportUnwanted`, and its defaults are two key sequences, Ctrl+X R and Ctrl+X Ctrl+R. Reporting doesn't answer the question; the prompt still waits for his decision afterward.

The action requires Claude Code v2.1.335 or later, and the Ctrl+X Ctrl+R default requires v2.1.337 or later. To choose different keys in `~/.claude/keybindings.json`, he must use the `PermissionPrompt` context and only letter keys, with Ctrl or Alt on the first key.